# Design note: what rewinding and summarizing leave behind in Claude Code

The actions in Claude Code's rewind menu (`/rewind`) change where a conversation stands, but they do not erase its record.

**After a rewind.** Messages you rewound past are still in the session's transcript. They stay there until the retention sweep, Claude Code's cleanup of session data by age, deletes that transcript. The prompts you typed also remain in your prompt history.

**After a summary.** The two Summarize options compress part of the conversation, yet the original messages are kept in the session transcript, and Claude can still reference their details. Files on disk are unaffected by summarizing.

**Deleting the record.** Deletion is a separate step, run in your shell and not inside the session:

```bash
claude purge
```

The command removes a project's transcripts, prompt history, and related state. It has one exception: images and large text that you pasted survive the purge and remain until the retention sweep deletes them by age. To get rid of them sooner, delete two things yourself:

- the directory `~/.claude/paste-cache/`
- each session's `images/` folder under Claude Code's temp directory

A developer who rewinds past an abandoned approach and wants it gone from the project's stored history would therefore run `claude purge`, knowing that it deletes the project's transcripts and prompt history. If screenshots or long text were pasted along the way, the developer either removes those locations by hand or waits for the sweep.